**Claude Opus 4.8 supports thinking, so I assumed both the `enabled` and `adaptive` types are available. Is that right, and what else does it support?**

Only `adaptive` is supported. The Claude Models API response for `claude-opus-4-8` marks thinking as supported overall, but under `thinking.types` it splits:

```json
"thinking": {"supported": true, "types": {"enabled": {"supported": false}, "adaptive": {"supported": true}}}
```

The same response gives Claude Opus 4.8 a `max_input_tokens` (context window) of 1000000 and a `max_tokens` (maximum output tokens) of 128000. Image input, meaning vision, and structured outputs are both supported. Effort is supported as well, including the `low` and `max` levels. To learn whether a specific thinking type works on a model, read its entry under `types` instead of stopping at the overall flag.